**Scan scope for mixed-model conversations**

The scan for preserved-thinking prefix breaks (cases where content ahead of a replayed `thinking` block has changed) must cover each turn of a conversation that is routed across several Claude models. Limiting it to the turn where the `model` field changed leaves a gap. When the switch is a downgrade to a model that cannot read Claude Fable 5.1's blocks, that turn reports only `model_binding_mismatch`, and an edit made alongside it stays masked until a later Claude Fable 5.1 turn. Measurement needs the same full coverage.